**Q: No e-signature integration here. Guessing that makes /signature-request useless to us?**

It still has a job to do. The /signature-request skill, part of the Legal Productivity Plugin in Anthropic's anthropics/knowledge-work-plugins repository, includes a separate path for when no e-signature tool is connected. In that case the skill directs Claude to do three things: generate a signing instruction document, provide the document formatted for wet signature (signing by hand in ink) or manual e-sign, and list every signer with their contact information.

Only the routing step differs between the two paths. Creating an envelope and sending it for signature belongs to the connected path, while accepting the document, running the pre-signature checklist and configuring signing come beforehand in either case.